**`PermissionRequest`**

`PermissionRequest` is one of the hook events that the Python and TypeScript versions of the Claude Agent SDK share. Hooks are callback functions that run your code in response to agent events, and this event is triggered when a tool call needs a permission decision. Its use is custom permission handling.